**Our release checklist flags anything labeled beta. Is the tool runner GA on at least the newer models, like claude-opus-5-6?**

No. The tool runner, the Claude SDK helper that runs your tools and handles the agentic loop, error wrapping and type safety, is in beta on every model. No model offers it as generally available. That holds for `claude-opus-5-6`, `claude-sonnet-5-6` and `claude-haiku-4-5-20251001` alike, so changing models won't clear the flag on your checklist. The entry points in the SDKs sit under the beta namespace as well: `client.beta.messages.tool_runner(...)` in Python and `client.beta.messages.toolRunner(...)` in TypeScript. The status is also beta on each supported platform, including the Claude API, Claude Platform on AWS, Amazon Bedrock, Claude Models on Google Cloud and Microsoft Foundry.